`The organization's settings won't apply on this computer` is a message that Claude Code can show when a developer signs in to an organization managed in the Enterprise Admin Console. It means the computer has Claude Code managed settings of its own, such as a `managed-settings.json` file, an MDM profile, or a registry policy. Because of them, the computer ignores the settings from the console.